Volunteers on an open-source mapping project type a chat command to get a digest of unresolved bugs. Behind it, a PHP handler posts a message into an existing Claude session. The developer has traced ordinary message requests before and wonders whether this beta call can sit inside the handler's trace too.

It can. Beta session calls in the Anthropic PHP SDK can be wrapped in an application's OpenTelemetry span, a timed unit of work. This code sends a `user.message` event holding a `text` content block while `summarize_issues` is active:

```php
use OpenTelemetry\API\Globals;

$tracer = Globals::tracerProvider()->getTracer('my-service');
$span = $tracer->spanBuilder('summarize_issues')->startSpan();
$scope = $span->activate();

try {
    $client->beta->sessions->events->send(
        $session->id,
        events: [[
            'type' => 'user.message',
            'content' => [['type' => 'text', 'text' => 'Summarize the open issues']],
        ]],
    );
} finally {
    $scope->detach();
    $span->end();
}
```

The handler's span contains the SDK span, which contains the API span.